**Q: Team policy keeps beta features out of production. That rules out the MCP connector for us, and I suppose tool examples too?**

Tool use examples are still open to you. The MCP connector needs a beta flag and `client.beta.messages.create(...)`, but `input_examples` is a plain field on a normal `tools` entry in the Claude API, with no beta header and no beta namespace. It shows Claude how to call a tool:

```json
{
  "name": "get_weather",
  "description": "Get the current weather for a location",
  "input_schema": {
    "type": "object",
    "properties": {"location": {"type": "string"}, "unit": {"type": "string", "enum": ["celsius", "fahrenheit"]}},
    "required": ["location"]
  },
  "input_examples": [{"location": "San Francisco, CA", "unit": "fahrenheit"}, {"location": "New York, NY"}]
}
```

The first example sets the optional `unit`, and the second passes only the required `location`.